**Q: I recall a customer saying medium effort is good enough as a default for Claude Opus 5.5. Am I remembering that correctly?**

You are. A customer quoted on Anthropic's Claude Platform page said, "Claude Opus 5.5 is the first model we'd default to at medium effort." Effort is the Claude Platform setting that lets developers choose how hard Claude works on a task. The customer reported that in its testing, Claude Opus 5.5 matched Opus 5 on high effort while using 20 to 25% fewer output tokens. It added that on long, messy investigations the model "always came back with a clear, actionable answer." This is one customer's finding from its own tests.